**Q: A teammate told me that Anthropic's testing-strategy skill counts accessibility as part of frontend testing. Is that true?**

Your teammate is correct. For frontend code, the testing-strategy skill in Anthropic's Engineering plugin lists four items: "Component tests, interaction tests, visual regression, accessibility".

Component tests check individual pieces of the user interface, and interaction tests check how the interface responds to user actions. Visual regression testing looks for unintended changes in how the interface appears. Accessibility testing checks that people with disabilities can use it. The skill places accessibility in the same list as the other three, as part of its strategy for the frontend component type. The Engineering plugin is published in the GitHub repository anthropics/knowledge-work-plugins.